Two backends power a hotel concierge chat that is resold to hotel chains. The newer one holds a credential valid for several workspaces, and the older one uses a Developer API key made for a single workspace. The engineer wants both to send guest conversations through the workspace that has Enterprise Frontier Safeguards (EFS) turned on.

Claude Platform routes a Messages API request through the workspace that its credential acts on, and the two backends settle that differently. The newer one chooses by sending the `anthropic-workspace-id` header, which selects the workspace when a credential covers more than one. For the older one, the scope of the Developer API key sets the workspace, so it needs a key scoped to the EFS workspace.

Both deserve a deliberate check, since a request through the wrong workspace can succeed without EFS.